**I'm new to the MCP community and I'm not listed as a member of anything. Do I need an invitation to get a security topic onto the Security Interest Group's agenda?**

No invitation is needed. Before each monthly call of the Model Context Protocol (MCP) Security Interest Group, the facilitators post a call for agenda in the `#security-ig` channel on Discord, and anyone can add topics to it. The group itself is open to anyone, so the steps are to join that channel on the MCP Contributors Discord, watch for the facilitators' post, and add your item. The group says that it wants contributors who engage with proposals and help move work forward, as opposed to people who only observe.